A user of Anthropic's clinical-trial-protocol skill (anthropics/life-sciences repository) who wants the whole protocol joined into one final document does not get it by finishing the operations and statistics stage. That stage, Step 4, writes the last of the protocol's sections without joining them to the earlier ones. Concatenation requires moving on to Step 5, and the file that Step 5 produces is `waypoints/protocol_complete.md`.